**Can I manage the Bundle for our on-call setup through the Claude Tag API like the others?**

No, that Bundle is changed in claude.ai. When a Bundle belongs to your organization's on-call setup, the Claude Tag API (beta, Claude Enterprise organizations only) answers a request to change it with status `400`, the code `bundle_on_call`, and this message:

```text
bundle_id: the on-call bundle is edited in claude.ai
```

The refusal applies even to a request that would change nothing. A sync job that writes to every Bundle will therefore fail on this one although its values already match, so leave it out of the job and make any edits in claude.ai.